Marisol is building an MCP server around a greenhouse sensor hub that announces a reading once and then forgets it. She wants agents to react to readings, but she worries she must first build a history store so that disconnected clients can catch up.

The MCP Events extension (SEP-3415, created 2026-10-05, status Final) lets clients subscribe to upstream happenings, and it does not require that store. Reliable, ordered delivery is supported but not mandated. The mechanism is the cursor, an opaque position that lets a client resume after a disconnect. When the upstream system is durable, the cursor makes at-least-once delivery with replay achievable. Many upstreams are push-only and have no history, and a mandate would force them to fake reliability. Because Marisol's hub is one of these, her server may opt out by returning `cursor: null`.